**Q: Enterprise Admin Console setup. Wrong organization in the account menu after copying data, and I found no managed profile blocking the admin console. Now what?**

Have the user switch organizations. In Claude Desktop on third-party (3P), the user opens the account menu at the bottom of the sidebar, chooses your organization, and signs in if the app asks. The goal is for the new device to show the same organization as the old one, which is one of the checks when chats, tasks, Code sessions, or projects are missing after a copy. This step applies only when no managed profile keeps the device off the admin console. If such a profile turns up, remove it and have the user relaunch Claude Desktop instead.